**Piece prices that include tooling**

Two piece prices do not measure the same thing when one supplier folds tooling into the unit price and another quotes tooling separately. A buyer using the `supplier-quote-request` skill still sees the bid with tooling folded in, but the comparison marks it with a flag so that the mismatch is visible. The trigger is a true value in `tooling_in_unit_price`, as set out in the supplier-bid contract of Anthropic's claude-for-manufacturing plugin.